Both `agent_identity.wag` and the `client_id` nested under it can block startup after a rollback of self-hosted Claude Managed Agents, each under its own condition. The first is the setting for workload authorization grants (beta), signed JWTs that the server trades for agents' OAuth access tokens. With it set, a 0.17 or earlier release can't start, since that release has no grants. `client_id` has a different trigger: any release that lacks `client_id` under `agent_identity.wag` can't start if it is set.